A warehouse planner had saved an internal inventory site, reachable only on the company network, in the browser inside Claude Desktop. After an update, Claude began asking permission again before reading the page, and he reported it as a bug.

It was an intended change for third-party deployments in Claude Desktop v6.28899.2 (2026-11-19). His administrator had set `mcpPersistentAlwaysAllowEnabled` to `false`. From that release, when the key was `false`, Claude asked again before it read or acted on a saved private-network site in the built-in browser.

The help desk could therefore tell the planner that the repeated question came from the organization's setting. The same `false` value also turned off the "Allow for all tasks" choice, added in that release for tools of a plugin's remote MCP server.